**Linking a repository to its PagerDuty service**

There are two ways a new repository gets paired with a PagerDuty service for risk scoring: automatic detection based on matching the repo's name, or the user's choice from a list. The pairing is cached afterward, and according to PagerDuty later checks are instant as a result. This happens when `/risk-score` is run on the new repo, using the PagerDuty Pre-Commit Risk Score plugin.